Measuring how long a script stayed active by reading a span's duration won't work in a Claude Managed Agents session with async tools (beta, header `managed-agents-2026-04-01`). The trace holds no such duration to read. A call that the API runs hangs from the turn span, the span for the period of `running` in which the call runs, rather than from a span for the script. The reason is a rule of the platform's OpenTelemetry output: a script has no OpenTelemetry span.